Signed doesn't mean checked. Helm, Argo CD and Docker all deploy a Claude Enterprise MCP tunnel without looking at the signatures that Anthropic's release workflow applies, so someone has to verify them before each install or upgrade. The verification covers the proxy image `images/tunnel-gateway`, the client image `images/tunnel-client` and the Helm chart `charts/tunnel`, each of which is published under `us-docker.pkg.dev/anthropic-public-registry`.